All traffic at an airline passes through a load balancer and a reverse proxy, and the network engineer has learned a lot from routing Model Context Protocol (MCP) requests along that path. He wants to share what happened in production, and he also has opinions on exactly how such intermediaries should behave.

Two MCP community groups overlap directly on gateway and proxy behavior patterns. The MCP Enterprise Interest Group (Enterprise IG) provides enterprise deployment context, while the Gateways IG focuses on technical gateway specifications.

His account of how a large organization deploys MCP behind proxies, and where header propagation or authorization handoff fell short, suits the Enterprise IG. His detailed views on the technical specification of gateway behavior suit the Gateways IG. In the Enterprise IG, the account must stay vendor-neutral and avoid promoting any particular gateway product.